Three regional teams at a furniture manufacturer each built their own poller for recent events, each with its own key, each tuned to stay around 250 requests a minute. Individually they look safe, but together they get throttled.

They all poll the Activity Feed of Anthropic's Compliance API, and the limit of 600 requests per minute is one budget per parent organization. What must stay below it is the aggregate rate across all keys, linked organizations, and concurrent workers, and three times 250 is 750.

The teams need to divide the budget between them and slow down before it runs out. This response header shows what is left in the current window:

```http
anthropic-ratelimit-requests-remaining: 0
```

Each poller can watch that value and space out its calls as it falls, rather than waiting for it to reach zero and produce a 429.